**To end someone's access to Claude Enterprise for good, is it better to remove them or to switch off their SSO account? I'm new to this.**

Either can keep a person out, and each has a catch.

- **Removing the member** takes them out of the organization. If their identity provider account stays active, automatic provisioning can add them back at their next sign-in.
- **Disabling the identity provider account** is an option if your organization requires single sign-on. It stops new sign-ins, but the person remains in your member list.

The Admin API removal is `DELETE /v1/organizations/users/{user_id}`. Where the identity provider manages membership (SCIM), you can remove the member only in the identity provider. The beta sign-out endpoint is no substitute, since a signed-out member can sign in again right away.